Kenji added a sign-in message to his company's Claude apps gateway. One developer reports seeing it in the browser but not in the terminal, while a colleague sees it in both places.

The message comes from `login_notice`, an optional top-level key in `gateway.yaml`. The gateway shows its text under the heading `Notice from <gateway hostname>` in two places: the gateway's verification page in the browser, and the interactive sign-in screen in the terminal. Both appear before sign-in, so anyone who can reach the gateway can read the text.

Version requirements differ between the two. Every gateway replica must run Claude Code v2.1.319 or later for the notice to work. The terminal screen additionally needs v2.1.319 or later on the developer's own machine. Since the browser page already shows the notice, Kenji asks the developer to check the local Claude Code version and update it if it is older.